**Direct VPC egress for Claude apps gateway on Cloud Run**

Direct VPC egress gives a Cloud Run service running Claude apps gateway a direct path to the private IP of its Cloud SQL database. The Google Cloud example turns it on with three flags on `gcloud run deploy`:

```bash
--network="$VPC" --subnet=cc-gateway-subnet --vpc-egress=private-ranges-only
```

Traffic bound for Google Cloud's Agent Platform endpoints and for `accounts.google.com` skips the VPC and heads straight to the internet, so Cloud NAT isn't required.